The Linear × Claude Managed Agents bridge connects Linear with Claude Managed Agents, Anthropic's hosted runtime for stateful, tool-using agents. After it moved from claude-cookbooks to claude-quickstarts, the claude-cookbooks README stated that "The bridge works the same way." The same README lists four things that changed in the move: how the agent and environment are defined and created, the route for the Anthropic webhook, the file that configuration is read from, and which Linear workspaces are allowed to install the agent.